**How do I save copies of my figures and uploads from the standalone Claude Science app, old versions included?**

These steps work only while you have access to the standalone app.

- **Files Claude created:** Open a project, select its name, then **Download artifacts…**. Check the files you want, noting that hidden files start unchecked, and select **Download**. The zip holds the newest version of each file, without comments. Repeat per project.
- **Files you uploaded:** Open **Files** and choose **Download** from the file's menu.
- **Older versions:** Open the file, use the arrows next to the version number (like v3) to reach the version you want, then select the **Download** icon. Older versions are marked "(old)," and you download them one at a time.